A procurement lead at a mid-sized software firm reads that a finance vendor uses an AI coding tool heavily, and she wants to know what the company actually does before she takes its engineering claims seriously. The company is Ramp, a financial operations platform. Ramp's spend management solutions enable merchant-level restrictions, automated approval workflows and streamlined expense processing, and its features help companies control spend and automate manual work.

Anthropic's customer story on Ramp also describes how the company builds. According to that story, Ramp is known for an engineering-first approach and has a reputation for development velocity, shipping new features almost every other day. The story says Ramp applied the same mindset behind its customer products to its internal development practices by adopting Claude Code, Anthropic's coding assistant that runs from the terminal.